A bootcamp instructor sets up Claude Code in VS Code for a class. She wants students to reach a plugin's install screen by typing one line, and she is puzzled that signing in with her Console account produced no API key.

Claude Code 2.1.353 covers both points in its VS Code extension. It added two forms of a command, each of which opens the named plugin's install step:

```
/plugin install <plugin>@<marketplace>
/plugin install <plugin> --marketplace <source>
```

The missing key is deliberate. In 2.1.353 the "Anthropic Console" sign-in was changed to no longer create an API key on most setups. To create one, she chooses "Anthropic Console (API key)" instead.